"Notes on confidentiality" is the last section of the `matter.md` template in the matter-workspace skill of Anthropic's ai-governance-legal plugin, from the claude-for-legal repository. A matter's confidentiality level is standard, heightened or clean-team, and for the latter two this section describes why. It also states who may see the matter files and whether cross-matter context, meaning reading files across matter folders, is permissible even if the setting is globally on.